An engineer at a university library tests his question-answering tool by matching each reply against an expected sentence. Good replies keep failing because they use different words or add a helpful example.

A model acting as judge solves this, as in the end-to-end evaluation of the July 2024 Claude Cookbook guide "Retrieval augmented generation". The judge compares a generated answer with a reference answer and grades substance rather than wording. In the recorded run, the judge, Claude 3.5 Sonnet, passed an answer that said "Claude Console" where the reference said "Developer Console". It passed another that left out the tab names Usage, Cost and Rate Limits as a minor detail. It also accepted extra details and code examples, provided they did not contradict the reference. The engineer can replace his string match with this judged comparison against his reference answers.